Priya is on call for a fleet of invoice-processing agents built with the Claude Agent SDK. When one misbehaves at night, she opens a shell in its container and hunts through printed output. Her other services already send their telemetry to a collector that her team operates, and she wants the agents to report there as well.

The SDK's observability support covers this. A hosted Claude Agent SDK deployment can export three kinds of OTEL data: traces, metrics, and logs. The destination is the operator's own collector, which here means the one Priya's team already runs.

This matters in a hosted setup because N concurrent sessions run as N separate `claude` CLI subprocesses, each with its own process tree. Exporting OTEL traces, metrics, and logs brings their telemetry to her collector, so she has somewhere to look other than individual containers.